**Rollout** on the Inference hooks settings page (Claude Enterprise) holds **Requests inspected (%)**, which limits inspection to a share of requests while you bring your AI security server up. It ranges from 0, which turns inspection off, to 100, which inspects everything. Each request rolls once for its whole conversation turn, so one conversation can be partially inspected across turns. Requests and files outside the sample proceed without inspection, even when failure handling is **Block the request**.